**Q: I've built plenty of spreadsheets by script and still get bitten. What traps does the xlsx skill in claude-agent-sdk-demos call out, and how does it say to test formulas?**

The xlsx skill in the excel-demo of anthropics/claude-agent-sdk-demos lists these among its common pitfalls:

- Check for null values with `pd.notna()`.
- Fiscal-year (FY) data often sits far to the right, in columns 50+.
- Search all occurrences of a match, not only the first.
- Check denominators before using `/`, to avoid `#DIV/0!`.
- Verify that cell references point to the intended cells, to avoid `#REF!`.
- Use the `Sheet1!A1` format for cross-sheet references.

Its testing strategy has three parts. Try formulas on 2-3 cells before applying them broadly, verify that all cells referenced in formulas exist, and test edge cases that include zero, negative and very large values.